**Claude Corps fellows are Anthropic employees, right?**

No. CodePath serves as the employer of record for Claude Corps fellows, meaning CodePath is the organization that formally employs them. Anthropic's role is to fund and manage the program, which it does in partnership with CodePath. The fellows themselves are early-career people trained in AI, and they spend a fully funded 12-month fellowship working full-time and in person inside a host nonprofit. So three roles are distinct in Claude Corps: Anthropic funds and manages it together with CodePath, CodePath is the employer of record, and the host organization is where the fellow does the work.